**A shared vault does not mean a shared token**

A triage agent and a billing agent can draw on the same vault entry for one MCP server and still hold separate access tokens. Running the triage agent in further sessions with that credential reuses the triage agent's token. If one of those sessions includes an inline agent or an outcome evaluation, it uses that same token, because the token of the session's agent applies. Claude Managed Agents allocates tokens this way for workload authorization grants (beta), set up with a `wag` credential.